An owner cannot act on a payroll warning that lacks a name and a date, which makes it noise, and one without a dollar figure is hard to prioritize. A made-up amount is judged worse still, so unknown hours are reported as an unknown cost. Those judgments lie behind a fixed four-part wording: who, when, what (with both numbers if there are two) and what it costs (if honestly computable). The format is required by the anomaly rules of payroll-prep in Anthropic's Small Business plugin.